Whether an output is headed "ATTORNEY WORK PRODUCT" or instead comes with research framing depends on one setup answer: who uses the plugin day to day. Lawyers get that header, while non-lawyers get the research framing along with checkpoints for attorney review ahead of steps that are legally consequential. The answer feeds every skill in the privacy-legal plugin, and it is collected by the `cold-start-interview` skill in Anthropic's claude-for-legal repository.